**We host our documentation on Mintlify, and a lot of our users work in Claude all day. I assume only some Mintlify sites get an MCP server, so would ours even have one?**

It would, since the assumption is mistaken: every Mintlify site comes with an MCP server. That server is what lets your users search your docs from Claude while they work. Mintlify's listing on the Claude Marketplace names this capability "Docs in Claude" and states it for every site on the Mintlify documentation platform.